**Where credentials rest in a Claude Enterprise MCP tunnel on Kubernetes**

The Helm chart for a Claude Enterprise MCP tunnel receives its tokens through Kubernetes Secrets. `values.yaml` identifies the tunnel by `tunnel.id` (such as `tnl_01...`) and `tunnel.domain` (such as `abc123.tunnel.anthropic.com`), but no token appears in it. It carries Secret names instead: `tunnel.connectTokenSecret: tunnel-connect` for the connect token that the tunnel client uses, and `certificates.setupTokenSecret: tunnel-setup` for the setup token, with which the setup component can add a certificate authority (CA) through the beta tunnel certificate API.

The connect token enters the cluster through a prompt, in bash or zsh:

```bash
kubectl create namespace mcp-tunnel
(
  printf 'Connect token: '; read -rs TOKEN; echo
  [ -n "$TOKEN" ] && printf %s "$TOKEN" |
    kubectl -n mcp-tunnel create secret generic tunnel-connect \
      --from-file=connect-token=/dev/stdin
)
```

Success is reported as `secret/tunnel-connect created`.

Networks with a forward proxy add a second place where a credential could be written. The proxy's address is set as `HTTPS_PROXY` in `values.yaml`, and both the pod spec and the Helm history store it, so a username and password stay out of it. When the forward proxy demands credentials, the preferred arrangement is a rule that admits the tunnel stack without them.

Leftover Secrets are the third concern. Setup keeps any CA that it finds in the namespace. If the namespace belonged to a removed install, `kubectl` answers `AlreadyExists`, which is harmless only when `kubectl -n mcp-tunnel get secrets` lists no Secret from that install. If one is listed, choose another install name containing `mcp-tunnel`, repeat the step with that name as the namespace, and delete any `tunnel-connect` Secret that the step created in the old namespace.